**Bling MCP: An ERP Connector for Claude**

Bling MCP is a plugin in the Claude marketplace through which people access and manage their Bling account from inside Claude. Its marketplace listing presents it as the official Model Context Protocol (MCP) connector for Bling, and the same listing calls Bling "Brazil's leading e-commerce platform."

The plugin links a Bling ERP (enterprise resource planning) account to Claude. According to the listing, once that link exists a user can query, manage and automate retail and online operations in natural language, "without writing a single line of code." In practice this means that the user states a request to Claude in ordinary sentences instead of programming an integration.

Three groups make up the intended audience: e-commerce sellers, multi-channel merchants and developers. What they share, in the listing's description, is that they rely on Claude to manage, analyze and automate their daily business operations.

The listing also makes three statements about security and governance. First, Bling remains the single source of truth for ERP data. Second, authentication requires a direct OAuth login. Third, that login strictly respects the permissions that the user already holds, along with LGPD privacy standards. Under this description, the permissions that apply when someone works through Claude are the existing ones and not a new set created for the plugin.